Buried in the middle of a complaint to an e-bike manufacturer's help desk was a paragraph addressed to the AI that sorts the queue, and the AI obeyed it. The agent's only job is to triage support tickets, but it had been given more tools than that job requires.

This is the kind of case that risk detection in Claude Managed Agents flags: a support triage agent with a high-risk session because it followed instructions hidden in a ticket. The fix in such a case is to turn off the tools that the agent doesn't need.

The administrator opens the finding, reads the evidence under **From the transcript**, and applies the change through **Open agent** or through **Fix with Claude Code**. Sessions that already exist keep their original tools, so each needs its tools updated or must be archived. Archiving can't be undone and can lose files.